**Decision guide: what Claude does when Seedance 2.0 i2v comes to mind**

This guide covers one rule of the QuickDesign skill in the anthropics/claude-plugins-community GitHub repository. It concerns two video models: `seedance-2.0-i2v` (Seedance 2.0 Image-to-Video, or i2v) and `seedance-2.0-r2v` (Seedance 2.0 reference-to-video, or R2V).

**Which model is the starting point for UGC (user-generated content) video?**
R2V is. The skill calls it the universal default for everything UGC.

**The user has supplied only one image. Does that make i2v the simpler choice?**
The skill says it does not. R2V handles a single `--reference-image` cleanly, and to the user that flag behaves exactly as i2v's `--image` does. The skill therefore recognizes no scenario in which simplicity justifies silently choosing i2v over R2V.

**May Claude select i2v on its own judgment?**
No. The skill tells Claude not to pick this model autonomously. When Claude is considering i2v, two routes are open:

1. Claude defaults to `seedance-2.0-r2v` instead.
2. Claude routes the choice through `AskUserQuestion`, so that the user can explicitly pick i2v.

For this rule, the i2v model card points to cardinal rule #0 in the skill's SKILL.md file.

**Why does the skill keep an i2v model card at all?**
The card is there so that the agent can recognize the rare cases in which i2v is the right call, and so that it can document the reason.